`networkPolicy.egress.mcpServers` lists your MCP servers when you use the egress policy of the Helm chart for Claude Enterprise MCP tunnels. Include servers in the release's own namespace, because the first entry ends the default rule that allows pods there. Leave `networkPolicy` out of `values.yaml` unless you use the chart's egress policy.

```yaml
networkPolicy:
  egress:
    enabled: true
    mcpServers:
      - {labels: {app: docs-mcp}, namespace: docs, port: 8080}
      - {cidr: 10.0.12.7/32, port: 9000}
```